**One agent ID is enough to launch the team**

Putting a lead and its delegates to work in the Claude Managed Agents beta takes a single reference, the lead's ID. Its saved `subagents.predefined_agents` list already says whom it may call, and the lead delegates as the work requires, also to unsaved inline agents if those haven't been disabled. Credentials for MCP servers ride along in `vault_ids` when they are needed. In Python the call is `client.beta.sessions.create`:

```python
session = client.beta.sessions.create(agent=lead_agent.id, environment_id=environment.id, vault_ids=[vault.id])
print(session.id)
```

Amazon Bedrock doesn't offer `multiagent_20261001`, the type under which `subagents` is set.